**Q: Somebody seems to have switched off Claude Code Review for our whole org. Which Compliance API event would show that, and what does it tell me?**

Look for `claude_code_review_config_updated` in `GET /v1/compliance/activities`. It records that Claude Code Review configuration was enabled or disabled for an organization. Its required boolean `enabled` says whether code review is now on, and `actor` identifies who made the change.

The optional fields describe the rest of the configuration:

- `environment_id` and `model`: the environment and model used for code review
- `per_review_limit_usd` and `repo_monthly_limit_usd_cents`: spend limits
- `review_level`: the organization's review level
- `show_tips`: whether tip-style pull-request comments are enabled
- `verification_enabled`: whether the verification stage is enabled